Film productions come and go quickly at a post-production studio, and each one gets its own Slack channel. An assistant follows a checklist to type different guidance for Claude into every channel, and steps get skipped in busy weeks.

The checklist can become code. Claude Tag is Claude answering in Slack threads when mentioned, and the Claude Tag API lets the studio's own systems manage it. Through the API, a program changes the settings of Slack channels and workspaces, audits those settings, and controls what Claude can access there. The tool that tracks productions can therefore store the right instructions for each new channel, and nobody configures it by hand.

Two conditions apply. The Claude Tag API is in beta, and only Claude Enterprise organizations can use it.